Reviewing a spreadsheet built from chart notes, a registry abstractor keeps hitting two questions: where did this number come from, and does this blank mean the note was silent? The clinical-note-extract skill in Anthropic's experimental Claude for Healthcare plugin answers both in its output. It takes one or more clinical notes plus a schema, the list of variables to extract, and returns one record per note. Each field in a record carries its value and its span, the verbatim passage of the note that the value came from, so the abstractor can check it against the original. When a value is absent, the field is an explicit null accompanied by a reason. The skill does not fill the gap with a guess. The plugin is not validated for clinical use.